**What can't an Admin API key do in the Anthropic Terraform provider?**

It has two limits on the Claude API. The first is coverage. Among the main organization types in the beta provider, an Admin API key handles only `anthropic_workspace`, `anthropic_workspace_member` and `anthropic_external_key`. It doesn't cover `anthropic_service_account`, `anthropic_workspace_service_account`, `anthropic_federation_issuer`, `anthropic_federation_rule` or `anthropic_federation_rule_workspace`. For those, use a login or a federation rule with the `org:admin` scope.

The second limit is on the provider block: one that authenticates with an Admin API key can't set `workspace_id`. From provider 0.2.0 an ordinary API key with no workspace scope may be paired with `workspace_id`, but Admin API keys are excluded from that exception.